With no current backup, an engineer at a travel booking site is rebuilding the lost `data/` directory of a Claude Enterprise MCP tunnel on Docker Compose. She has recreated the directory and stored the connect token. Now she needs to know where the certificates come from.

The answer depends on the host and on who supplied the certificate authority (CA) or server certificate:

- **Her own CA, on the first host:** copy the CA in with the command used when setting up the certificates.
- **Her own server certificate, on any host:** use the copy command from that same certificate setup.
- **A CA that setup created:** run setup with a new token on the first host.
- **An added host, not using her own server certificate:** copy the certificate from the first host instead.

After setup passes or the copy finishes, she creates both containers again, unless switching to a CA that setup added already did so.